# One, two or four packages: OpenTelemetry installs across Anthropic SDK languages

Tracing the Anthropic SDK with OpenTelemetry starts from the same pattern in each language: bring the Anthropic SDK to its latest version, then add the OpenTelemetry SDK with a console exporter (which prints spans) if the application doesn't use the OpenTelemetry SDK already. What varies is how many packages each command names. Python, PHP, Go and TypeScript show the range.

Python is the shortest case, with a single package in each command:

```bash
pip install --upgrade anthropic
pip install opentelemetry-sdk
```

PHP also needs just one OpenTelemetry package, `open-telemetry/sdk`. Its first command is the longer one, because it requires `guzzlehttp/guzzle:^7` next to `anthropic-ai/sdk`:

```bash
composer require "anthropic-ai/sdk" "guzzlehttp/guzzle:^7"
composer require open-telemetry/sdk
```

Go names two OpenTelemetry paths, one for the SDK and one for the `stdouttrace` exporter. The Anthropic SDK comes from a path that ends in `/v2`:

```bash
go get github.com/anthropics/anthropic-sdk-go/v2@latest
go get go.opentelemetry.io/otel/sdk go.opentelemetry.io/otel/exporters/stdout/stdouttrace
```

TypeScript has the longest list, four packages in the `@opentelemetry` scope: `api`, `sdk-trace`, `context-async-hooks` and `core`.

```bash
npm install @anthropic-ai/sdk@latest
npm install @opentelemetry/api @opentelemetry/sdk-trace @opentelemetry/context-async-hooks @opentelemetry/core
```

In all four blocks, the first line applies to every application that wants tracing. The second line is conditional, and an application that already uses the OpenTelemetry SDK leaves it out.